A Fastmail customer who wants Claude to work with their actual account can use the Fastmail MCP server, which is offered in the Claude marketplace. It serves Fastmail customers and accounts, and it uses MCP, an open standard by which AI clients reach external data and tools. According to Fastmail, the things a user asks for are done on the user's real account.